**Will sessions keep working while we migrate self-hosted Claude Managed Agents sandboxes to Agent Sandbox `v1beta1`? I'd assumed this was invisible to users.**

Don't count on it. Sandboxes, the pods where each session's shell and file tools run, can stop working from the moment of the GKE cluster upgrade until the move to `v1beta1` ends. The exposure covers that entire window and isn't limited to one command.

Two precautions follow. Rehearse the whole move on a staging cluster before touching production. Then schedule the real move for a time when few sessions are running.